**Two comparisons from the sample Acme Insurance claims manual**

Acme Insurance is a made-up company. Its internal "Auto Claims Adjudication Manual" exists as sample data in Anthropic's claude-cookbooks repository on GitHub, at `cost_optimization/assets/policy_manual.md`. Sections 6 to 8 supply an invented authority and approval matrix, escalation and reserve rules, letter templates with bracketed placeholders, and regulatory and timeline requirements. Two distinctions in those rules are worth setting side by side.

**Reservation of rights compared with full denial**

A full denial, template DEN-FULL-01, announces a decision: "we must respectfully deny coverage for this claim." It states a factual basis and quotes the exclusion.

A reservation of rights letter, template ROR-01, goes out while the matter is unsettled. The insured learns that the insurer has identified a question as to whether coverage applies. Investigation and defense continue as appropriate, but the insurer states that "we reserve the right to deny coverage, withdraw from defense, or seek reimbursement if it is determined that coverage does not apply." The letter does not itself deny the claim, and it says so.

**Adequate reserving compared with stair-stepping**

Under Section 6.3, a reserve is adequate when it reflects probable ultimate exposure. A best-case figure does not meet the rule. Reserves are reviewed at 30/60/90 days and at any adverse development.

Stair-stepping is the manual's term for "repeated small reserve increases to avoid authority triggers." Each claims role in the matrix has a reserve authority, for example $15,000 for an Adjuster I and $200,000 for a Claims Supervisor. The definition joins a pattern, many small increases, with a purpose, avoiding those triggers. The manual prohibits the practice and says it is audited monthly.